The flag `read_only` on a Claude Tag Bundle credential answers one question: can the Claude Tag API (beta, Claude Enterprise organizations only) change this credential? A value of `true` means that it can't, so updates and deletes sent through the API are refused. The flag doesn't describe what Claude can do with the credential, and `true` doesn't mean that Claude is restricted to reading data from the service that the credential is for.